Requests per minute (RPM) is one unit in which Claude API rate limits are expressed, but enforcement can happen over intervals shorter than a minute. A limit of 60 RPM, for instance, might be applied as 1 request per second. As a result, a short burst of requests can exceed the limit and produce rate limit errors even when the total for the minute stays under 60.